Before spending days collecting her own examples, a backend developer wants ready-made training data for a first trial of finetuning Claude on Amazon Bedrock. The Claude Cookbook's August 2024 tutorial on finetuning Claude 3 Haiku includes such a sample: the "JSON Mode" dataset at `datasets/json_mode_dataset.jsonl`, which teaches a model to respond to all questions with JSON.

The file is JSONL, so each line is one JSON object. This Python code loads every line and prints the first example, which shows her the format to follow later:

```python
import json

sample_dataset = []
dataset_path = "datasets/json_mode_dataset.jsonl"
with open(dataset_path) as f:
    for line in f:
        sample_dataset.append(json.loads(line))

print(json.dumps(sample_dataset[0], indent=2))
```

She can then upload this file to Amazon S3 and point a Bedrock finetuning job at it.